**Q: We're done trying out Claude apps gateway on AWS. What's the proper way to remove everything Terraform created?**

A: Teardown of the module in `examples/gateway/aws/terraform` of anthropics/claude-code takes three steps. Set `deletion_protection = false`. Run `terraform apply`, which records that setting on RDS and the ALB and flips RDS to `skip_final_snapshot`. Then destroy.

```bash
# after setting deletion_protection = false
terraform apply
terraform destroy
```

Don't skip the apply in the middle. The provider checks the value held in Terraform state, not the one in your config, so a destroy run straight after editing the variable would still refuse.